A meetup organiser is putting together an evening on demos that accompanied Claude model releases. He wants to compare several of them side by side, and he would like to read a record of an actual run before trying any of them on stage.

Both needs are addressed by how entries are written in the `launch-demos/` directory of anthropics/claude-code-playground, the GitHub repository maintained by the Anthropic DevRel team. Every entry follows the same template, `_template/README.md`, so the write-ups share a common structure and he can compare one with another.

For the record of a run, an entry links to a transcript where one can be shared. That link is conditional: an entry is not guaranteed to have one. When he finds no transcript link, he still has the exact prompt and setup that each launch demo provides.